**`bottleneck`** is the JavaScript library that the meeting-automation guide in the partner-built Zoom plugin for Claude (anthropics/knowledge-work-plugins) uses for client-side rate limiting of Zoom API calls. The guide builds a limiter with two options. `minTime: 100` is annotated as capping traffic at 10 requests per second, and `maxConcurrent` is set to 5.

```javascript
const Bottleneck = require('bottleneck');

const limiter = new Bottleneck({
  minTime: 100,  // 10 requests per second max
  maxConcurrent: 5
});
```